Someone who has one name to letter, a whole list of names, a short run of a few words or the full alphabet, and who wants that text drawn as bubble letters, can find a plugin for the job in the Claude marketplace. Turning those four kinds of text into bubble letters is the stated purpose of the plugin called Bubble Letter Generator.